**My understanding is that insurance policies appear under "Relevant Agreements" in the legal plugin's incident brief, and privilege sits in a different section. Have I got that right?**

Yes. In the incident brief produced by the `/brief` skill of Anthropic's legal plugin, "Relevant Agreements" lists contracts, insurance policies or other agreements that may be implicated by the incident. Privilege concerns belong in "Immediate Legal Considerations", which also covers regulatory notification requirements and preservation obligations. The template describes the two sections this way:

```
### Immediate Legal Considerations
[Regulatory notification requirements, preservation obligations, privilege concerns]

### Relevant Agreements
[Contracts, insurance policies, or other agreements that may be implicated]
```